Claude for PowerPoint, Claude's add-in for PowerPoint, answers targeted questions about a presentation. A user might ask "What data sources are cited on slide 7?" or "Does this deck address regulatory risk?" Claude searches the content of the deck and gives a direct answer. This is helpful when someone has shared a deck before a meeting and the user needs to review it.